Every Monday, a bookkeeper at a dental group prepares a note for the partners: which bills come due soon, which invoices are still unpaid, and whether card purchases are rising. The group's records live in BILL, and pulling the note together means looking through four kinds of records.

The BILL integration for Claude covers this work. According to its listing in the Claude marketplace, it lets Claude search bills, payments, invoices and card transactions, and summarize what is due, outstanding or trending. The bookkeeper connects BILL to Claude and asks in plain words, for example, "Summarize the bills that are due and the invoices that are outstanding." A second request about what is trending in card transactions supplies the last part of the note. The access is read-only, so the work consists of searching and summarizing.